Chromium lives at `/opt/pw-browsers/chromium` in Claude Managed Agents (beta) cloud sandboxes and serves as the browser for Playwright, the browser automation library. It is not on `PATH`. Playwright is pre-installed for Node.js and for Python, where the package belongs to the `python3` interpreter. Both packages locate Chromium with no configuration, because the sandbox sets `PLAYWRIGHT_BROWSERS_PATH` to `/opt/pw-browsers`.